**I'm new to this. I assume the build-mcp-app skill gives me starter HTML, so I don't have to write a picker or a confirm dialog from a blank page. Is that right?**

Yes. The `build-mcp-app` skill in Anthropic's `mcp-server-dev` plugin includes `references/widget-templates.md`, which provides reusable HTML scaffolds for four kinds of widget: picker, confirm, progress and display. A widget here is an interactive component that an MCP server serves and the host renders inline in chat. The skill suggests a picker when the user must choose from a list Claude can't rank, a confirm dialog for destructive or billable actions, a progress widget for long-running jobs the user wants to watch, and a display widget for visual output such as charts, maps or diffs.